Comic-book editors use an agent to reletter pages, and they can hit a stop button when it heads the wrong way. The app then sends the issue to the printer queue as finished, even though half the speech balloons are untouched.

The cause is a shared stop reason. When you interrupt a Claude Managed Agents (beta) session, it emits a `session.status_idle` event whose `stop_reason.type` is `end_turn`. That is the same value used when the agent finishes its turn normally, so `end_turn` alone doesn't show that the lettering was completed.

The app should remember that it sent the interrupt and check that record before treating `end_turn` as completion. In either case the way forward is the same: send a `user.message` when there is more work for the agent, such as the editor's corrected instructions.